**I already manage API keys with an Admin API key. Can that same key create and list service accounts in the Claude API?**

No. Admin API keys are not accepted by either endpoint. Create Service Account and List Service Accounts both require an OAuth access token with the `org:admin` scope, which comes from `ant auth login --scope org:admin` or from a workload identity federation rule. With that token, the calls are:

```
POST /v1/organizations/service_accounts
GET  /v1/organizations/service_accounts
```

`POST` creates a service account, and `GET` lists service accounts. Anthropic's guide "Manage WIF with the Admin API", where WIF means workload identity federation, is the related reference.